**An example `Host` entry for Claude Desktop SSH through a jump host**

`Host devbox` below is an example `~/.ssh/config` entry, on your computer, for a Claude Desktop SSH connection. It sends the connection through a jump host, a machine between yours and the remote one, and sets a 120-second timeout:

```text
Host devbox
  HostName devbox.internal.example.com
  User alice
  ProxyJump bastion.example.com
  ConnectTimeout 120
```

`ProxyJump` names the jump host, and `ConnectTimeout 120` exceeds the 90 seconds that jump host connections must surpass. Place the entry above any `Host *` entry that sets `ConnectTimeout`, then quit and reopen Desktop.